Putting away a dream that is still queued or processing takes two calls in Claude Managed Agents. Dreams are research-preview jobs that reorganize agent memory, and archiving one in `pending` or `running` is refused with 400, so the cancel comes first:

```python
client.beta.dreams.cancel(dream.id)
client.beta.dreams.archive(dream.id)
```

A dream that is already `completed`, `failed` or `canceled` needs only the second Python call. The step cannot be reversed, because there is no unarchive, and doing it twice has no extra effect. `client.beta.dreams.archive` fills in `archived_at` and leaves `status` as it was.